Advisory refresh is the first tier of the two-tier schedule the Anthropic SDK uses to renew a cached Workload Identity Federation token, the short-lived Claude API access token obtained by exchanging an identity provider's JWT. It happens at expiry minus 120 seconds, when the SDK tries a new exchange. If the token endpoint is unreachable, the SDK goes on serving the cached token, which remains valid for roughly 90 more seconds.